A pending `tool_use` block, one whose `tool_result` has not yet been supplied, changes how thinking is left out on the Claude API. Preserved thinking lets a client remove thinking blocks from the start of the history, from the end, or entirely, but the assistant turn that holds the pending call should keep its thinking. Code that strips thinking blocks should look for an unanswered tool call in a turn and skip that turn.